`private_key_jwt`, `client_secret_post` and `none` are the entries of `token_endpoint_auth_methods_supported` in the discovery document for signing in with Claude (beta). They are the listed ways to authenticate a client at the `token_endpoint`, `https://auth.claude.com/v1/oauth/token`. A companion field, `token_endpoint_auth_signing_alg_values_supported`, gives the signing algorithms supported for that authentication:

```text
ES256      ES384      ES512
PS256      PS384      PS512
RS256      RS384      RS512
ML-DSA-44  ML-DSA-65  ML-DSA-87
```